After updating Claude Code, a site reliability engineer whose company uses Google Cloud notices that a long pause in the foreground, meant to wait out a deploy, no longer goes through. She asks whether something is broken.

The block is expected. Anthropic's changelog states that in Claude Code 2.1.310 or later, long foreground sleeps are blocked in the setups where the Monitor tool became newly supported. Those setups are Amazon Bedrock, Google Cloud, Microsoft Foundry, and configurations with telemetry or nonessential traffic disabled.

Monitor now works in those same setups and covers the waiting. It runs a command in the background and feeds each output line back to Claude, so Claude can wait on her deploy and respond when something happens instead of sleeping and checking back.